**Predicting cache hits after changing a segmented Claude prompt**

Adding a turn to the end of a conversation, with nothing earlier altered, lets a Claude Messages API request reuse its cached tools, instructions, documents and prior history. Replacing the retrieved documents leaves two segments reusable, the tools and the instructions. Altering the conversation alone preserves three: tools, instructions and documents. These outcomes describe Claude prompt caching with four explicit breakpoints, where `cache_control` ends each segment in the order tools, instructions, documents, conversation.